Picture a PDF uploaded to the Claude Files API at 09:00 with a three-hour lifetime. It expires at 12:00, because the time is counted from the upload. A developer who decides at 11:00 that the file is needed until evening cannot move that deadline, and a message sent at 13:00 that references the file fails. The setting behind this timeline in the Anthropic C# SDK (12.41.0 or later, through `client.Files.Upload` with no beta header) is a property of `FileUploadParams`:

```csharp
ExpiresInSeconds = 10800,
```

Reaching the expiry time does not amount to guaranteed deletion.